At a civil engineering firm, Beatriz maintains the internal list of Claude Desktop plugins, published as a marketplace whose `source` is `url`. One faulty entry used to make the other plugins vanish from view, so she pulled suspect entries out by hand. This week she added a plugin to the list, and colleagues say they can't add anything.

Claude Desktop v19.39161.1 (2026-12-17) improved the Plugins page for such marketplaces on third-party (3P) deployments like hers. The page began showing all plugins at once and downloading one only when it's added or installed by policy, and a faulty plugin no longer hid the others.

Her new symptom points to `manifestSha256`. If that value is set, it must be updated whenever the plugin list changes, or people can't add plugins. Beatriz checks for it and updates it after each edit to the list.